**Environment file format for `ant apply`?**

*Managed Agents, `ant apply`. My agents are Markdown files. Are environments Markdown as well, or is there a special schema?*

An environment is a YAML file, such as `environments/cloud.yaml`, and its content is the environment create body: the same fields you would send to create the environment through the Claude API.

```yaml
# environments/cloud.yaml
name: summarizer-env
config: {type: cloud, networking: {type: limited, allow_package_managers: true}}
```

This defines a cloud environment called `summarizer-env` with limited networking that allows package managers. Run `ant apply environments/cloud.yaml` with Anthropic's `ant` CLI 2.18.0 or later to create or update it. Its ID is recorded in `claude-lock.json`.